**Post-incident review: the stopped install we nearly skipped (Claude Enterprise MCP tunnels)**

*Trigger.* An Owner's account in our Claude Enterprise organization could have been compromised. No cluster or host was under suspicion, so the compromise response had us check our MCP tunnels before archiving anything. We secured the account first and then checked both active tunnels.

*Collecting fingerprints.* The check starts with the engineer printing the fingerprint of the certificate authority (CA) for every install of a tunnel's stack. Our first pass on tunnel A covered only the running Helm install. A stopped install shared that cluster, and stopped installs and installs that share a cluster or host all belong in the check. The engineer went back and printed it with its own name and cluster context. Tunnel B runs on Docker Compose, so its fingerprint came from its own deployment directory.

*A blank result.* The stopped install printed nothing. It had connected to tunnel A in the past, and a proxy can use an old CA that the command doesn't print. We added the old fingerprint from our records to the list, and it matched a certificate under **Certificates** on the tunnel's page. Tunnel A had nothing unknown.

*The real finding.* Tunnel B had a token that no cluster or host used and that no Owner recognized, which makes it unknown. All of that tunnel's CA fingerprints were on record, so nothing ruled out revocation. The Owner revoked the token. Revoking an unknown item doesn't close the matter, because the response to a compromised tunnel follows either way.

*Return to the response.* We went back to the step that had sent us to the check, and the Owner archived tunnel B only. Having failed the check, tunnel B needed no second one.